**`permissionPrompts: 'none'` (TypeScript Claude Agent SDK)**

The option `permissionPrompts: 'none'` in the TypeScript Claude Agent SDK stops Claude Code from calling the `canUseTool` callback at the final step of permission evaluation. A `PermissionRequest` hook still has a chance to decide the call. If the hook makes no decision, Claude Code denies it. The option requires Claude Code v2.1.259 or later.

```typescript
permissionPrompts: 'none'
```